During a demo rehearsal for a hotel concierge tablet, the C# developer needs one Claude request to go to a different server and to give up after 42 seconds. He isn't sure how to express the time limit or how to copy the existing settings with two values swapped.

In the Anthropic C# SDK, `WithOptions` receives a function from the current options to modified ones, and a C# `with` expression builds the modified version. `BaseUrl` is given as a quoted address, and `Timeout` is a `TimeSpan`, so 42 seconds is written `TimeSpan.FromSeconds(42)`.

```csharp
using System;
using Anthropic;
using Anthropic.Models.Messages;

AnthropicClient client = new();

MessageCreateParams parameters = new()
{
    MaxTokens = 1024,
    Messages = [new UserMessageParam { Content = "Welcome a guest to the hotel." }],
    Model = Model.ClaudeOpus5_6,
};

var message = await client
    .WithOptions(options =>
        options with
        {
            BaseUrl = "https://example.com",
            Timeout = TimeSpan.FromSeconds(42),
        }
    )
    .Messages.Create(parameters);
```

The original `client` keeps its own address and timeout.